**Q: Is there a way to offer Claude dozens of tools without spending context on all their descriptions up front?**

Yes: defer the definitions with the tool search tool. On the Claude API, everything in a request counts toward the context window, and tool definitions are included along with the system prompt and every message in `messages`. In a multi-turn conversation the tools configuration is part of each turn's input, so a large set occupies room that history and output could otherwise use. The tool search tool lowers the context that the definitions themselves consume by deferring them. Prompt caching would not free the space, because cached prefixes still occupy the context window and only their price changes.